A recipe app runs on Claude Models on Google Cloud (Google managed). Most users ask for quick ingredient swaps, but some want a week of meals balanced against a budget. The developer sorts requests by keyword to guess which ones deserve careful reasoning, and the sorter often guesses wrong.

Adaptive thinking does that job: Claude determines for each request whether to think and for how long. On Claude Models on Google Cloud (Google managed), it is available through the Messages API for these models:

* Claude Fable 5.2, 5.1 and 5
* Claude Mythos 5.2, 5.1 and 5
* Claude Opus 5.6, 5.5, 5, 4.8, 4.7 and 4.6
* Claude Sonnet 5.6, 5.5, 5 and 4.6
* Claude Haiku 5.5

The developer picks one of these, removes the sorter, and adds this field to the request:

```json
"thinking": {"type": "adaptive"}
```